Porting Claude token counting code from Python to TypeScript changes the method name and the call style, while the way the result is read stays put. In TypeScript the call is awaited and receives one object with the model ID and the messages:

```typescript
const resp = await client.messages.countTokens({model, messages});
```

The count is still `resp.input_tokens`, underscore included. So the Anthropic Python SDK's `client.messages.count_tokens` becomes `client.messages.countTokens` in the TypeScript SDK, and in either language `model` should be the ID used for inference.